An organization may want to end the arrangement in which a task begun in Claude Desktop goes on to do work in the browser by way of the Claude in Chrome extension. One route is for an Owner to switch the extension off altogether in organization settings. The second route goes through the organization's Enterprise configuration instead of that toggle: the admin edits the configuration and disables the setting named `isLocalDevMcpEnabled`.